# How the model picker is filled in Claude Desktop on 3P

Claude Desktop on 3P gets the models in its picker in one of two ways. It can ask the inference provider for them at launch, which is called model discovery, or it can read a list that the administrator supplies.

Discovery is controlled by the boolean key `modelDiscoveryEnabled`, available since version 1.8089.0 and on when unset. It depends on the provider's model-list endpoint, so an administrator whose network cannot reach that endpoint should turn it off. With discovery off, `inferenceModels` becomes required and has to use full model IDs, because tier aliases (short names such as `sonnet`) need discovery.

The supplied list is `inferenceModels`, an object array available since version 1.2581.0. Its models replace any that the app discovers, and the first entry is the default. An entry is either a model ID string or an object with a required `name`:

```json
[
  {"name": "claude-sonnet-5", "supports1m": true},
  "claude-opus-4-8"
]
```

Each ID must be the provider's exact one. Vertex uses the publisher ID (`claude-sonnet-5`), Bedrock uses the inference-profile ID (`us.anthropic.claude-sonnet-5`), Foundry uses the deployment name, and a gateway uses the ID that its `/v1/models` endpoint returns.

The two mechanisms interact in one more case. If `modelDiscoveryEnabled` is unset and the provider is a gateway or the Claude API, also on AWS or Google Cloud, the app skips discovery when `inferenceModels` is set without tier aliases. The list above contains no aliases, so on those providers discovery would not run.